Month end is approaching, and a finance manager wants to know what the company spent on calls, texts and faxes through Zoom. The IT lead, in the same meeting, asks whether one internal app could also report on call quality.

Both requests fall under one permission in the Classic OAuth Scopes reference that ships with the Zoom plugin in Anthropic's knowledge-work-plugins repository. The scope `phone:read:admin` ("View all users' phone information") lists three spending reports: Get call charges usage report, Get SMS/MMS charges usage report and Get fax charges usage report. For quality and activity it lists Get call QoS (quality of service), List past call metrics, List call queue analytics, Get operation logs report and List an account's inbound blocked statistics. None of these eight appears under the single-user scope `phone:read`, so the reporting app is matched by the admin read scope.